An API developer works mostly inside one package of a repository that holds many packages. The notes about the whole project sit at the top of the repository, and he asks whether Claude will see them while he works two folders down.

The claude-md-improver skill, part of the CLAUDE.md Management plugin in anthropics/claude-plugins-official, addresses this in a note within its Discovery phase. CLAUDE.md files supply project context to Claude Code, and the skill states: "Claude auto-discovers CLAUDE.md files in parent directories, making monorepo setups work automatically." A monorepo is a single repository containing several packages, like his.

By the skill's account, the root `./CLAUDE.md`, which holds the primary project context shared with the team, is discovered from a package folder because it sits in a parent directory. Module-level context for his package goes in a file matching `./packages/*/CLAUDE.md`, such as `./packages/api/CLAUDE.md`.